Mei's campaign files are scattered: exports in Downloads, the brief on her desktop, last week's slides attached to an old email. She manages ads for an online bookstore and wants Claude Cowork to see everything relevant at once.

The answer is a working folder, a single folder on her machine that she points Cowork at. Into it go the platform exports, the campaign brief, and last period's recap deck. A folder such as Campaigns / Spring-Launch / performance might hold:

- google-ads-export.csv
- meta-ads-export.csv
- ga4-conversions.csv
- recap-deck-wk16.pptx

Claude Cowork uses the folder in both directions. It reads the source files from it, and it writes the analysis, the recap deck, and the artifact link back to it. Mei drags the files in, points Cowork at the folder, and finds the results beside the inputs.